**Three environments: is one flag enough for file copying?**

*We run self-hosted Claude Managed Agents on Kubernetes with three environments. Can I flip one switch somewhere so agents get attached files and return outputs?*

No, the setting is per environment, and there are two values to edit. In each environment's sandbox values file, set `sandbox.files.enabled` to `true`. In the same file, make `sandbox.workspace.size` large enough for three things together: a session's attached files, its outputs and its working directory.

Before turning copying on, build every sandbox image, custom ones too, with the scripts and `ant` version in your release's archive, or new sandbox pods can't run any session. You also need the `cma-filesync` image built and pushed, and a Helm upgrade of each environment's sandbox chart. The Files API is in preview on self-hosted servers.